Silent failure is the costliest way Claude prompt caching goes wrong in production. Prompt caching reuses a prompt prefix that an earlier request stored, and when that reuse stops, the Claude API raises no error. Requests still succeed and the only visible effect is a larger bill. The cause is usually a regression: caching worked when the code was first written, then a later change to prompt assembly made every request miss the cache. Such a miss can run for months before anyone spots it.